**Follow-up questions act as if Claude's previous answer never happened. My loop breaks as soon as there's no tool call. What did I miss?**

Check where the `break` sits. If you test `stop_reason` before saving the response, the final answer and its thinking blocks never reach the history. In a Claude API tool loop with thinking, append first and test second. In this Python SDK code, `send()` wraps `client.messages.create`:

```python
while True:
    response = send()
    messages.append({"role": "assistant", "content": response.content})
    if response.stop_reason != "tool_use":
        break
    ...  # run the tools, append the results
```

The loop keeps going while `stop_reason` is `"tool_use"` and exits on any other value. Because the append comes first, the closing response is stored as well, and later turns can see it.